A marina's assistant often gets several requests from Claude in one response, such as berth availability and fuel-dock hours. The developer wrapped the whole batch in a single error handler, so one broken lookup skips all those after it.

In a manual Python loop on the Claude API, the `try/except` belongs around each `tool_use` block (each individual tool call), so every call gets an answer. Successes and failures collect in one list. The assistant turn is appended first, then all results as a single user message. Here `run_tool` is the developer's dispatcher:

```python
tool_results = []
for block in response.content:
    if block.type == "tool_use":
        try:
            result = run_tool(block.name, block.input)
            tool_results.append({
                "type": "tool_result",
                "tool_use_id": block.id,
                "content": json.dumps(result),
            })
        except Exception as exc:
            tool_results.append({
                "type": "tool_result",
                "tool_use_id": block.id,
                "content": str(exc),
                "is_error": True,
            })

messages.append({"role": "assistant", "content": response.content})
messages.append({"role": "user", "content": tool_results})
```